**Briefing: Zoom Team Chat channels, members and mention groups**

*Subject.* The granular OAuth scopes for Zoom Team Chat, as recorded in `skills/oauth/references/granular-scopes.md` of the partner-built Zoom plugin for Claude (anthropics/knowledge-work-plugins). A granular scope is the OAuth string listed against a given API endpoint.

*Channels.* In the reference's Chat Channels table, a channel is created with `team_chat:write:user_channel`. The resource name then changes: `team_chat:read:channel` gets a channel, `team_chat:update:channel` updates it and `team_chat:delete:channel` deletes it. A user's channels are listed with `team_chat:read:list_user_channels`. All five have an `:admin` variant.

*Members.* The same table assigns `team_chat:read:list_members` to listing members and `team_chat:write:members` to inviting them. Removing a member and leaving a channel share `team_chat:delete:member`, while removal in bulk uses `team_chat:delete:batch_members`. Each of these four has an `:admin` variant. Joining a channel is the exception, since it lists only the singular `team_chat:write:member` and no admin form.

*Mention groups.* The Chat Channel Mention Group table uses one resource name with four actions, each available with `:admin`. A group is created with `team_chat:write:mention_group` and deleted with `team_chat:delete:mention_group`. Listing a channel's mention groups, or the members of one group, takes `team_chat:read:mention_group`.

*Point to note.* Membership changes are scoped differently for the two objects. Channel members are invited and removed through write and delete scopes, but adding channel members to a mention group, removing them and updating the group's information all fall under `team_chat:update:mention_group` or `team_chat:update:mention_group:admin`.